**Server-side classifier review in cloud sessions**

Server-side classifier review means the server checks Claude Code's auto mode actions as part of the session's model requests. A Claude Code cloud session in an Anthropic-hosted environment asks for it on any plan when you start the session from the web, from the mobile app, or from the desktop app with **Cloud** selected. Sessions that a cloud scheduled task starts are on a different footing: they ask the server as Anthropic rolls the feature out.